Approval from Anthropic arrived last week, so a developer at a shipbuilder assumes that everything his engineers send through a vendor's Claude-based parts-catalog assistant now goes unretained. A colleague asks whether that holds for every request and whether the vendor has done its part.

What the shipbuilder applied for through the vendor's link is the data retention exemption. It lets Covered Models, meaning the models that require data retention, run under the vendor's Legacy zero data retention (Legacy ZDR). The company's own approval is not enough, because the exemption has limits:

- The vendor must have Legacy ZDR.
- The vendor must have completed its own steps with Anthropic.
- Cyber Verification Program requests aren't covered.

The developer should confirm the first two points with the vendor, and treat any Cyber Verification Program requests as outside the exemption.